**Q: I submitted a batch with the Message Batches API in Python. Can I loop over the answers straight away?**

Wait until the batch finishes, because batches process Messages requests asynchronously. The Claude Cookbook's Message Batches API tutorial (October 8, 2024) uses two helpers of its own with the Anthropic Python SDK's beta namespace. `monitor_batch` polls `retrieve`, and `process_results` iterates over `results` only once `processing_status` is `"ended"`. Here is a shortened version, where `complex_batch_id` is the `id` returned when the batch was created:

```python
import time
import anthropic

client = anthropic.Anthropic()

def monitor_batch(batch_id, polling_interval=5):
    while True:
        batch_update = client.beta.messages.batches.retrieve(batch_id)
        if batch_update.processing_status == "ended":
            return batch_update
        time.sleep(polling_interval)

def process_results(batch_id):
    for result in client.beta.messages.batches.results(batch_id):
        print(result.custom_id, result.result.type)

batch_status = monitor_batch(complex_batch_id)
if batch_status.processing_status == "ended":
    process_results(batch_status.id)
```